**Decision Guide: Matching a Question to Alpha Vantage MCP Server Data**

Once the Alpha Vantage MCP Server has been added to Claude from the Claude marketplace, the type of question determines which part of its data applies.

**If the question concerns a company's finances or valuation,** ask for fundamentals. Financial statements, the price-to-earnings (P/E) ratio, earnings per share (EPS), market cap and dividend yield can all be pulled. Relevant tool names are `BALANCE_SHEET`, `CASH_FLOW` and `COMPANY_OVERVIEW`.

**If the question concerns sentiment or market positioning,** there are two routes. One is news sentiment, which the server scores by ticker. The other is options data, where the server analyzes options chains, put-call ratios and volume/open-interest ratios.

**If the question calls for a technical indicator,** the server has 50+ to query. RSI, MACD, moving averages, Bollinger Bands and VWAP are among them. The tool list includes entries for this area named `AD`, `ADOSC`, `ADX`, `ADXR`, `APO`, `AROON`, `AROONOSC`, `ATR`, `BBANDS`, `BOP`, `CCI` and `CMO`.

**If the question concerns currencies or raw materials,** turn to the server's forex and currency exchange rates or its global commodity prices. The commodity coverage extends to gold, silver, oil, natural gas and agricultural goods, and its tools include `BRENT`, `COPPER`, `ALUMINUM`, `CORN`, `COFFEE` and `ALL_COMMODITIES`.

Some questions draw on more than one branch. A study of a coffee retailer, for instance, might pair `CASH_FLOW` with `COFFEE` and then add the news sentiment score for the retailer's ticker.